Contributors to a home-automation project keep adding paragraphs to `CLAUDE.md`, and git reports only lines added and removed. The lead developer wants a script that shows how the working copy compares with the last commit in Claude tokens.

Git supplies the committed text, the file system supplies the current text, and the Anthropic Python SDK counts each. Two calls are needed because the Claude API's `count_tokens` endpoint is stateless.

```python
from anthropic import Anthropic
import subprocess

client = Anthropic()
def count(text: str) -> int:
    return client.messages.count_tokens(
        model="claude-opus-5-6",
        messages=[{"role": "user", "content": text}],
    ).input_tokens

before = subprocess.check_output(["git", "show", "HEAD:CLAUDE.md"], text=True)
after = open("CLAUDE.md").read()
print(count(after) - count(before))
```

`git show HEAD:CLAUDE.md` yields the file as last committed. A positive number means it has grown since then. The result holds for `claude-opus-5-6`; counts are model-specific, so the ID should be the one used for inference.